Lucas is writing the cleanup step of a Go test suite. After each run he wants to retire the deployments that his tests created, so he copies the `Delete` call he uses for sessions. The compiler reports that the method does not exist.

In the Anthropic Go SDK, the beta service `client.Beta.Deployments` has no `Delete` method. What it offers instead is `Archive`, which takes a context, the deployment ID and `anthropic.BetaDeploymentArchiveParams`:

```go
var params anthropic.BetaDeploymentArchiveParams
archived, err := client.Beta.Deployments.Archive(ctx, deploymentID, params)
```

The call is a POST to /v1/deployments/{deployment_id}/archive rather than an HTTP DELETE. It returns `*anthropic.BetaManagedAgentsDeployment`, the same type that `New`, `Get` and `Update` return, so Lucas's cleanup step archives each deployment and receives the deployment object.